While reading the charter of the Model Context Protocol (MCP) Governance Working Group, Samir spots a dead link and a misspelled word. He nearly lets them go, assuming that any change to a charter means a long round of approvals.

Small repairs like these have a lighter route. Editorial fixes to the charter, meaning typos, broken links and rewordings that do not change meaning, may land autonomously, without the Working Group consensus and Core Maintainer approval that other amendments need. Samir can report both problems in the `#governance-wg` Discord channel. The editorial category is intentionally narrow. Anything that changes the meaning, scope or applicability of an existing rule is substantive. If Samir also wanted to change the cap of 2 Leads per organisation, that amendment would need Working Group consensus first and then approval by Core Maintainers.